**Why searching Confluence Cloud means using v1**

A client built on the Confluence Cloud v2 REST API (paths under `/api/v2/`) has nowhere to send a search, as v2 offers no endpoint for it. The confluence plugin's API reference, in Anthropic's claude-tag-plugins repository, puts it this way: "v2 has no search endpoint. Use v1." Searches are written in Confluence Query Language (CQL) and sent under `/rest/api/`. Finding content calls for `GET /rest/api/content/search`, finding users calls for `GET /rest/api/search/user`, and a search across everything goes to `GET /rest/api/search`.